A retirement announcement for a Claude model appears on Anthropic's model deprecations page before the model is retired, and for publicly released models the notice is at least 60 days. Anthropic additionally emails customers who have active deployments of that model on the Claude API. Developers on a cloud platform should not count on that email, even if Anthropic operates the platform. They should check which retirement dates apply to their platform instead.